**Batches stay apart, or biology disappears**

Too few shared genes can leave batches unmixed after single-cell RNA-seq integration; adding more highly variable genes and checking how much the gene sets overlap is the remedy. Removing real biological variation is the other failure, called over-correction, and the fix is to run scANVI, the model that extends scVI with cell type labels. Both diagnoses come from the troubleshooting table in the scRNA-seq integration reference of the scvi-tools skill in Anthropic's bio-research plugin.